Seconds after a platform marks a customer for Enterprise Frontier Safeguards (EFS), Anthropic has usually decided, and the decision can be a decline despite the mark. Only **Pending** and **Rejected** show up in the Claude Console, so a positive outcome has to be read from the API. This Python code fetches the user profile:

```python
client = anthropic.Anthropic()

profile = client.user_profiles.retrieve(profile_id)

print(profile.programs)
```

The underlying request is `GET /v1/user_profiles/{id}`, and the field that carries the result is `programs.efs`, spelled `Programs.Efs` in C# and Go.